A translation agency runs its Claude workloads in several workspaces, and its finance lead wants one daily sheet that shows what each dollar paid for. The developer planned to send a separate query per breakdown and join the results by hand.

The cost endpoint of the Usage and Cost Analytics API (beta) makes that join unnecessary, because all seven dimensions below fit in one request. Setting `time_bucket_width="1d"` splits rows by day. The Python SDK sends the beta header and fetches further pages during iteration, so `limit=1000` sets only the page size.

```python
client = anthropic.Anthropic()

rows = client.beta.organization.analytics.cost.list(
    starting_at="2026-09-01T00:00:00Z",
    ending_at="2026-09-08T00:00:00Z",
    time_bucket_width="1d",
    group_by=[
        "workspace_id",
        "model",
        "service_tier",
        "context_window",
        "inference_geo",
        "cost_type",
        "token_type",
    ],
    limit=1000,
)

for row in rows:
    group = row.group
    print(
        f"{row.starting_at} {group.workspace_id} {group.model} {group.service_tier} "
        f"{group.context_window} {group.inference_geo} {group.cost_type} {group.token_type}: "
        f"{row.cost.amount}"
    )
```

Each row keeps its dimension values in `row.group` and its amount, in cents, in `row.cost.amount`.